**New to the email-agent demo from anthropics/claude-agent-sdk-demos. How does an action's code load one specific message, and what if it isn't there?**

An action is a one-click operation whose TypeScript `handler` receives a `context` object of type `ActionContext`. To load a single email, call `await context.emailAPI.getEmailById(emailId)`. The example template `forward_bugs_to_engineering` tests the result straight away. When nothing comes back, it returns a failed result with the message "Bug report email not found" before it reads any field of the email, asks for an AI analysis or sends anything:

```typescript
const email = await context.emailAPI.getEmailById(emailId);

if (!email) {
  return {
    success: false,
    message: "Bug report email not found"
  };
}
```